**Finding API material for Claude Code scheduled tasks under an older name**

Developers who want to start a Claude Code cloud scheduled task over HTTP should search for the word "routine", because the API side of this research preview feature still uses the name it had before the rename. The reference page is titled "Trigger a routine through the API". The payload tag is `<routine-fire-payload>`. The response `type`, the beta header, and the path of the endpoint likewise carry the earlier term. That endpoint is `/fire`, and the routines it refers to are the same thing as scheduled tasks.